# Code Review: A Shell Helper for the Claude API's Get Invite Endpoint

**Submitted change.** A teammate added a bash function that looks up an organization invite through the Claude API:

```bash
get_invite() {
  curl https://api.anthropic.com/v1/organizations/invites/$INVITE_ID \
      -H 'Authorization: Bearer $ANTHROPIC_API_KEY'
}
```

**Comment 1: the endpoint choice is right.** The ticket asks for the details of one invite whose ID is already known. Get Invite exists for that purpose: it retrieves a single invite by ID and responds with an `OrganizationInvite` object.

**Comment 2: the quoting breaks authentication (must fix).** The request authenticates with a bearer token in the `Authorization` header. Bash does not expand variables inside single quotes, so this version sends the literal text `$ANTHROPIC_API_KEY` instead of the key. Double quotes are needed around that header.

**Comment 3: the missing version header is allowed.** On Get Invite, `anthropic-version` is an optional string, so leaving it out is not an error in the request's shape. The endpoint's example call does send it, with the value `2026-10-21`, and the reviewer suggests matching that call. Single quotes are fine for this header because it contains no variable.

**Revised version:**

```bash
get_invite() {
  curl https://api.anthropic.com/v1/organizations/invites/$INVITE_ID \
      -H 'anthropic-version: 2026-10-21' \
      -H "Authorization: Bearer $ANTHROPIC_API_KEY"
}
```

**Comment 4: document the output.** A short note above the function should say that it prints one `OrganizationInvite` as JSON, so callers expect a single object rather than a list of invites.